**Model ID already says `claude-fable-5-2` in staging. What do experienced teams go through next, in order, when coming from Claude Fable 5.1?**

Five items follow the ID change:

1. **History edits.** If your code assembles `messages` itself, run the migration guide's prefix check test.
2. **Model switches.** Most models can't read Claude Fable 5.2's thinking blocks, so check which router or fallback switches keep the reasoning.
3. **Computer use.** Outside Amazon Bedrock, `computer_20251124` returns a 400 error; declare `computer_toolset_20260801`.
4. **Advisor.** With the advisor tool and a Claude Fable 5.2 executor, set the advisor's `model` to `claude-fable-5-2` or `claude-mythos-5-2`.
5. **Evals.** Rerun them with an effort sweep beginning at the default, `high`.